**Q: Removing a channel from Claude Tag fails with `slack_channel_enabled`. Should I disable Claude for the whole workspace and retry?**

Turn Claude off on the channel itself, not on its workspace. In the Claude Tag API (beta, Claude Enterprise only), a request to remove a Slack channel usually needs Claude to be off. A `400` with the error code `slack_channel_enabled` means that Claude is on in that channel and that nothing was removed. Claude can be on through the channel's own setting or through one that the channel inherits, and the fix is the same in both cases. Once Claude is off on the channel, send the removal request again.

One exception exists: for an organization with a restricted compliance configuration, such as zero data retention, removal doesn't need Claude off.